**What is sent when an edit is shown on another device**

Showing a Claude Code edit on a second device started to involve less uploaded content on January 5, 2027, with version 2.1.359. The edit's diff is uploaded, and a complete copy of the file is left out. For git-ignored files, `claude remote-control` also stopped attaching a whole-file git diff. These changes belong to Remote Control, the feature that displays a session on a person's other devices.